**`CLAUDE_CODE_FORWARD_SUBAGENT_TEXT`**

`CLAUDE_CODE_FORWARD_SUBAGENT_TEXT` is a Claude Code environment variable, available in v2.1.211 or later. Set to `1`, it emits subagent text and thinking blocks in the output of `claude -p --output-format stream-json`, exactly as the `--forward-subagent-text` flag does. It exists for a harness, meaning a program that invokes `claude`, that can't pass the flag itself. The two differ in one respect: outside non-interactive mode with stream-json output, the flag exits with an error, while the variable is ignored. Nested invocations therefore keep working when the variable is set process-wide.

```bash
export CLAUDE_CODE_FORWARD_SUBAGENT_TEXT=1
```